A caching regression on the Claude API is the usual way prompt caching breaks. The implementation works when it is first written, and a later change to prompt assembly makes every request miss. Three typical culprits are a new dynamic field in the system prompt, a feature that rewrites conversation history, and a tool list that has stopped being deterministic. Since requests still succeed without errors, such a regression can go unnoticed for months. A bad first implementation is the less typical cause.